The developability checks reference in Binder Gauntlet, a skill in Anthropic's anthropics/life-sciences GitHub repository for designing and checking de novo miniprotein binders, is limited to open tools. Its inputs are a design's sequence and the designed (or re-predicted) model of the binder–target complex. The software it calls for is python, biopython, freesasa (or biotite/prody) and DSSP, and everything in it runs on CPU in seconds per design.